**The type for the agent that a session thread runs (Amazon Bedrock)**

A `session_thread`, a thread within a session in the beta Managed Agents API for Amazon Bedrock, runs a resolved agent, and the API has a type that represents that agent. Two names are tied together in its definition:

```
BetaManagedAgentsBedrockSessionThreadAgentEntry = BetaManagedAgentsBedrockSessionThreadAgent
```

The right-hand side is `BetaManagedAgentsBedrockSessionThreadAgent`. The name set equal to it, which differs only by the suffix `Entry`, is `BetaManagedAgentsBedrockSessionThreadAgentEntry`.